While reviewing a session on her game's physics code, Hannah sees the same folder instructions delivered twice: once to the main agent and again to a helper it started.

This is documented behaviour of Claude Code's agents-md mod. A subagent that is not a fork gets a nested `AGENTS.md`, one in a subdirectory, at its own first `Read` under that directory, even when its parent's loop was already given it. The engine does not hand such a subagent a nested `CLAUDE.md` again.

A fork, which shares its parent's prompt prefix when the Agent tool starts it, matches the engine on both sides: the mod copies the parent's delivered nested files to the fork's loop and does not attach them again. The difference appears only in `claude-md-or-agents-md` (the default) and `claude-md-and-agents-md`.